A law firm's IT manager fixed the Ping attribute mapping for Claude and ran a full sync, but new logins still failed, and several associates had stray free accounts from the outage.

Cleanup after a Ping Identity SSO/SCIM email mismatch goes through Claude's Support team. Free personal accounts created by mistake, which can happen when organization creation was not restricted, are removed by contacting Support. Ghost accounts, meaning seats provisioned under the wrong email, also need Support to deprovision them. If ghost accounts occupy all contracted seats, new logins fail, which may explain the firm's trouble. Once they are gone, affected people may need to be re-invited or re-provisioned. This applies to Claude Enterprise plans and Console organizations that use SCIM provisioning with PingOne or PingFederate.